**What a `ui.render` hook hands back to Claude Code**

When a Claude Code mod (a plugin that runs its own hooks module) adds something to the interface, it does so from a `ui.render` hook. The hook runs for a render site, an extension point such as `Pane` or `AbovePrompt`, and returns a tree describing what to draw. The pieces that make up that tree are called elements. `Box`, `Text`, `Button`, `Code`, `Input`, `Select`, and `Svg` are among them, and a mod combines these to build its output.